The built-in browser of the Claude desktop app, as used in chat and Cowork, can be restricted from Claude Code server-managed settings on Claude for Teams and Claude for Enterprise plans. An Owner who sets these restrictions should expect them to affect the desktop app too, because the app reads two particular keys on its own. Those keys are `disableBrowserExternalNavigation` and `browserExternalPageTools`.